**IAM permissions for a self-hosted sandbox worker on AWS**

To let your worker process serve a self-hosted environment in Claude Managed Agents (beta) on Claude Platform on AWS, its IAM principal needs permissions from two places. One is a policy of your own that allows a pair of AWS Security Token Service actions: `sts:GetWebIdentityToken` and `sts:TagGetWebIdentityToken`. The other is a managed policy attached to that same principal, named `AnthropicSelfHostedEnvironmentAccess`.